**Q: Freelancer here. No Max, Ultra, or Team subscription, and no enterprise behind me. What's my actual first step to start calling the Claude API?**

Buy credits. Open the Billing page in the Claude Console at `platform.claude.com/spending/billing` and purchase at least $5 USD worth, which is the minimum. The other two ways in don't match your situation: the included monthly API credits belong to Claude Max, Ultra, and Team plans, and asking sales about a trial is for organizations evaluating the Claude API for enterprise use. Waiting for something free won't help, because the Claude API offers no free tier, no self-serve trial, and no free credits for new accounts. A standard account like yours can pay with a major credit card.